Most upgrade preparation for self-hosted Claude Managed Agents changes settings only in the new release's files, but replacing PgBouncer transaction mode with a direct connection before 0.20.0 is an exception. Both releases' files get the database's own address, which keeps the connection direct if you roll back. Only the currently running release has the change applied at this point. After any restart completes, confirm the servers' health by starting a session. The value being edited is the servers' connection string, named `database.url` on Kubernetes.